**Evaluation criteria: Format, Valid Syntax, Task Following**

Evaluation criteria state what counts as a good output from a prompt, and they need to be clear before any grader (the component that scores outputs) is implemented. For a code generation prompt, Claude Academy's course on Claude with Google Cloud's Vertex AI gives three example criteria. Format means returning only Python, JSON or regex without explanation. Valid Syntax means that the produced code has valid syntax. Task Following means that the response directly addresses the user's task with accurate code.